# Five mistaken claims about Claude on SWE-bench Pro, corrected

The corrections draw on Anthropic's internal cost and score runs on SWE-bench Pro, a public software engineering benchmark. Effort levels such as `low`, `medium`, `high`, and `xhigh` trade cost for intelligence.

**"These scores rank Claude on the public leaderboard."** They do not. Anthropic used 482 problems picked to fit its evaluation harness. The Claude Opus 5.5 system card is not a valid comparison either, since it reports `max` effort on a different problem set.

**"Memorized tasks reverse the comparisons."** A model judge did find strong signs of recall on some problems. With those removed, every comparison pointed the same way and every tie held. Score gaps moved less than 2 points, and cost ratios changed by at most 11% of their value.

**"So recall has been ruled out."** The recount cannot show that, because models might have seen the unflagged problems in training too. Confirm the comparisons on your own tasks.

**"A stronger first pass makes retries cheaper."** For Claude Opus 5.5, starting at `medium` and re-running failures at `high` solved 96.0% to 97.1% for about $0.24 USD. Starting at `high` and retrying at `high` solved 96.9% for $0.31 USD. A `low` start reached 96.4% to 97.5% for about $0.17 USD, cheaper than either.

**"`xhigh` changes everything."** The measured effects were modest. In a single run, Claude Opus 5.5 at `xhigh` added about 1.4 points over `high` and cost 2.5 times as much; the 16,384-token cap per turn cut off 2 of its attempts and none at the three lower levels. Claude Sonnet 5.5 at `xhigh`, given a Claude Opus 5.5 advisor through the advisor tool, consulted it on 3 of 20 problems, or 4 of 20 with the suggested coding system prompt, always on its attempts with the most turns.